**One server, and an auction that can't pause**

An auction house runs its Claude Enterprise MCP tunnel on a single Docker Compose host, and clerks look up lots through Claude while bidding is live. A config edit can't wait until evening.

With the normal redeploy, the host takes no new requests until its open calls end and the new tunnel client connects. A separate no-gap procedure avoids that by starting a second Compose project from the same directory before stopping the first. It requires all four of these conditions:

- The tunnel is below its tunnel client limit.
- `docker-compose.yaml` has only the services `setup`, `mcp-proxy` and `tunnel-client`.
- That file has no `name`, `networks`, `ports`, `container_name` or named volume.
- The MCP servers don't use the first project's Docker network, because the new project gets its own.

If any condition fails, deploy the change with the gap.